# Configuration review: a locked-down non-interactive Claude Code job

A team runs Claude Code in non-interactive mode. The job passes a file to `--agents` and another to `--mcp-config`, has `permissions.blockWritesOutsideWorkingDirectories` on, and sets this environment variable:

```text
CLAUDE_AGENT_SDK_DISABLE_BUILTIN_AGENTS=1
```

**Comment 1: the variable removes the fallback subagent.** In non-interactive mode it strips out every built-in subagent, `general-purpose` included. An Agent tool call that omits `subagent_type` then fails:

```text
subagent_type is required: the general-purpose agent is not available in this session. Available agents: ...
```

The same error arises when the main-thread agent's `tools: Agent(...)` allowlist has no `general-purpose` entry, so check that too.

**Comment 2: this error is usually tolerable.** The `Available agents` list gives Claude names to retry with. If Claude keeps failing, unset `CLAUDE_AGENT_SDK_DISABLE_BUILTIN_AGENTS` or add `general-purpose` to the allowlist. Logs from versions before v2.1.235 show this failure as `Agent type 'general-purpose' not found`.

**Comment 3: don't ask Claude to update its own launch files.** With `permissions.blockWritesOutsideWorkingDirectories` on, which confines writes to the working directories, Claude can't write anything Claude Code treats as a settings file, since such a file can lift the block. The failure reads `Writes to Claude Code settings files are blocked while permissions.blockWritesOutsideWorkingDirectories is on`. Files given to `--agents` and `--mcp-config` fall under that rule, so edit them yourself.

**Comment 4: server-managed settings have a different route.** Their stored copy, and the files kept with it, are protected in the same way. Ask an Owner to make the change in server-managed settings.